**Q: If I hit Rewind by mistake in a Claude Code cloud session, I can just undo it, right?**

No. A cloud session has no Undo for Rewind. Claude Code 2.1.334 added a confirmation before Rewind in cloud sessions of Claude Code on the web, so you are asked before it happens. That confirmation includes a "Don't show again" option if you would prefer not to be asked in future. The same release added a second confirmation in Claude Code on the web, which appears before you regenerate or delete a scheduled task's API token.